**The MCP request flow in Claude for Desktop**

A question asked in a Model Context Protocol (MCP) host such as Claude for Desktop moves through six steps:

1. The client sends the question to Claude.
2. Claude analyzes the available tools and decides which one or ones to use.
3. The client executes the chosen tools through the MCP server.
4. The results go back to Claude.
5. Claude formulates a natural language response.
6. The response is displayed to the user.

Tools here are functions that an MCP server provides for the language model to call, with user approval.